A ride-booking company's scheduled collector pages the on-call engineer whenever a server error interrupts its security check of Claude Enterprise organizations. Most of these errors call for a retry. The collector uses the Compliance API's Security posture results endpoint, `GET /v1/compliance/organizations/{organization_id}/security_posture`, whose 503 and 504 responses fall into two groups.

A 503 `overloaded_error` with `error.details.error_code` set to `posture_evaluation_failed` says the result could not be produced. The collector should wait for `retry-after` and try again. If the same organization hits this error on later runs, the team contacts Anthropic support once.

A 503 carrying no `error_code`, or a 504 `timeout_error`, signals a temporary failure. Exponential backoff handles these: each retry waits longer than the one before. The collector's handler can branch on the presence of `error_code` and track recurring evaluation failures per organization.